A disallowed inference geography affects a Claude Managed Agents session with async tools (beta, header `managed-agents-2026-04-01`) unevenly. While the workspace doesn't allow the session's geography, a `user.message` event is rejected with status 400, and an answer to a call might get that error too. Interrupting the agent remains possible. The fix is to allow the geography again.